An operations developer has an agent that pulls reports from a vendor portal through a browser. Large files finish several steps after they begin, small ones finish at once, and he has been emitting a start and a finish notice for every file regardless. The `browser_state` block of the Claude API's beta Messages endpoint, sent in a `tool_result` after a browser toolset member call, handles the two cases differently in its `state_changes` array. For a slow file, the completion (`BetaBrowserStateChangeDownloadCompleted`) is reported in a later result with the same `download_id` as its earlier `download_started`. For a file that finished during the very call that started it, the completion is reported with no prior `download_started`. Each result allows at most one state change per `download_id`, so his paired notices for a quick file must shrink to the completion alone.